**Q: Our notes say the Zoom RTMS media connection times out after 35 seconds, and that Zoom reconnects us if it drops. Are both still accurate?**

Neither is, according to the `zoom-rtms` skill in the partner-built Zoom plugin (anthropics/knowledge-work-plugins on GitHub). The March 2026 protocol changes to Zoom Realtime Media Streams (RTMS) raised the media socket keep-alive timeout from 35 seconds to 65 seconds. The signaling socket was not part of that increase and remains around 60 seconds. On reconnection, the skill is blunt: "Reconnection is YOUR job." RTMS does not auto-reconnect, so your backend has to re-establish a dropped connection itself.